Subtotal: For Brands is a Claude marketplace plugin that, besides answering questions about shared retail purchases, manages retailers for a brand's Subtotal account. It shows which retailers are enabled for the account, together with their Subtotal Link URLs. A user can enable or disable a retailer through the plugin and can control who sees that retailer in Subtotal Link.